Recent commit history is what one Claude marketplace plugin uses as the basis for the commit messages it generates, and it looks at staged and unstaged changes alike through automatic analysis. Both abilities are listed among the key features of Commit Commands, the plugin that provides `/commit` and `/commit-push-pr`.